**How do I change the spend cap on an existing Claude Managed Agents session to $5?**

Call `client.beta.sessions.update` with the same `budget` shape that `sessions.create` accepts. The `amount` is an integer string in cents, so $5.00 is `"500"`. Passing `"5"` would mean five cents.

```python
import anthropic

client = anthropic.Anthropic()
BETAS = ["managed-agents-2026-04-01"]

client.beta.sessions.update(
    session.id,
    budget={"type": "limit", "max_list_cost": {"currency": "USD", "amount": "500"}},
    betas=BETAS,
)
```

Here `session` is the session you created earlier. The Python SDK needs `anthropic>=0.121.0` for the `budget` parameter, and budgets use the `managed-agents-2026-04-01` beta header. USD is the only accepted currency. The new `max_list_cost` must be above what the session has already consumed. This call only adjusts an existing cap, because a session created without a budget can never gain one later.